At a regional logistics firm, Tomás packaged the dispatch team's procedures so that coworkers could use them in Claude. He never submitted the package publicly. Now his manager asks whether anyone uses it, and Tomás is unsure where to look.

What he built is a Claude plugin, a package that people add once and that can hold skills, an MCP connector, commands or agents. When a builder distributes a plugin personally or inside an organization, the usage figures are in Claude Code or on the plugin's page in claude.ai. Tomás should check Claude Code if the plugin was rolled out to Claude Code users, and the plugin's page in claude.ai if colleagues use it on claude.ai.

The developer portal covers a different case: it holds the figures for plugins and connectors listed in Anthropic's directory.